**The agent's container is gone after I paused it, but I need what it wrote to `/workspace`. Am I out of options?**

If the session has a `/workspace` volume and it hasn't been deleted, you can still reach the files. Self-hosted Claude Managed Agents gives you two routes: copy from the container or pod while it's running, or mount the volume read-only. With the sandbox ended, the read-only mount is the one left. The volume is named `<project>-ws-<session-id>` on Docker Compose and `workspace-<sandbox-name>` on Kubernetes.

On either route, copy with a tool that doesn't follow symbolic links; `tar` is one. A session that had no volume lost its files along with the sandbox.